**Ready before the field season**

Dr. Achterberg, a volcanologist who leads a university lab, wants her students working with Claude before fieldwork begins in three weeks. She needs to know what the process involves and how long it is likely to take.

The Claude Team plan for scientists, the discounted Team subscription for academic and non-profit research groups, has three sign-up steps:

1. She opens the program page, claude.com/programs/team-plan-for-scientists, and starts an application as the principal investigator (PI) or lab lead.
2. She verifies her eligibility by confirming her institutional affiliation. Most applications are reviewed within seven business days.
3. Once approved, she gets an email and can set up the workspace and invite her group right away.

Seven business days describes most applications, not all of them, so applying today gives her the most margin.